Rakuten evaluated existing AI coding tools and found a consistent problem with them. Most required constant human guidance, and most couldn't navigate complex codebases written in multiple languages. Anthropic's case study on Rakuten says that Claude Code, Anthropic's AI coding tool, solved both issues, and it describes the outcome as autonomous development at enterprise scale.